"Safety status: not assessed (no breakdown diagnosis records in this drop)" is the line a morning production report carries when the plant's data drop includes no diagnosis records at all. It is written a single time, following the lockout check's lines. The wording "no safety issues" is forbidden, since having no records is not a clear safety status, and an empty maintenance or quality export is never taken to show nothing open. The instruction to Claude comes from `daily-production-report`, a skill in Anthropic's Claude for Manufacturing plugin.